Roughly five minutes is the time to set aside, going by the listed duration, and six is the number of questions to expect. Those two figures describe a short closing test on Claude Academy, one that a learner takes after working through the course content. It is the course quiz that ends AI Fluency for educators.